**Do I need a separate search result for each part of a document?**

*I'm feeding our API guide to Claude through the Messages API for RAG. It covers auth, rate limits and errors. Does each topic need its own `search_result` block?*

No. A `search_result` content block, which carries your own retrieved content so Claude can cite it, has a `content` array that accepts several text blocks. All three topics can share one `source` and one `title`:

```json
{
  "type": "search_result",
  "source": "https://docs.company.com/api-guide",
  "title": "API Documentation",
  "content": [
    { "type": "text", "text": "Authentication: All API requests require an API key." },
    { "type": "text", "text": "Rate Limits: The API allows 1000 requests per hour per key." },
    { "type": "text", "text": "Error Handling: The API returns standard HTTP status codes." }
  ],
  "citations": { "enabled": true }
}
```

Each entry has the form `{"type": "text", "text": "..."}`.